`POST /users/{userId}/meetings` is the third and final call in the user-and-meeting creation flow of the Zoom plugin, found in the anthropics/knowledge-work-plugins repository. It runs after the Zoom user has been created and activated, and it creates a meeting for that user. The plugin's guide lists three returned values:

```
POST /users/{userId}/meetings
Returns: meeting_id, join_url, start_url
```